**Claude API, Claude Platform on AWS, Claude Models on Google Cloud: GitHub access on each**

The Claude API, Claude Platform on AWS, and Claude Models on Google Cloud (Anthropic managed) each offer GitHub access through the Managed Agents API. GitHub access lets an agent's session mount a repository and connect to the GitHub MCP server for pull requests. The status is beta on all three platforms, and each one covers all models that the feature supports, such as `claude-opus-5-6`.